No administrative job done from code, whether it is managing members, reporting cost or reading activity records, starts with the API for that job. It starts with getting a credential. For Claude Console organizations and Claude Enterprise organizations alike, that credential comes under the heading Admin API keys and tokens. These differ in purpose from Developer API keys, which call Claude in one workspace or several.